A coworking space's room-booking assistant needs one function that points its Claude workspace at the company's Amazon S3 bucket. The first draft sends only the bucket's ID.

With customer-owned storage in Enterprise Frontier Safeguards (EFS, in beta), attaching through the Admin API is a workspace update, `POST /v1/organizations/workspaces/{workspace_id}`. EFS needs Anthropic Human Review off, and an attach alone leaves it on, so the draft is missing a second setting. In Python:

```python
import anthropic

client = anthropic.Anthropic()

workspace = client.beta.organization.workspaces.update(
    "wrkspc_01JwQvzr7rXLA5AGx3HKfFUJ",
    inference_data_privacy={
        "safeguards_storage": {
            "type": "external",
            "external_storage_id": "estrg_01SDCCSbTxrXDpWc1phhtcfK",
        },
        "human_review": {"type": "disabled"},
    },
    betas=["efs-2026-10-01"],
)
```

The `estrg_` value identifies the External Storage, Anthropic's record of the activated bucket. Confirm the organization of your key or token beforehand, because the first successful attach ties the bucket to it, and you should treat that tie as permanent.